**Sending a vault secret only to its own service**

Responses to sandbox requests are not redacted in Claude Managed Agents (beta), so a host that receives a real key and echoes request headers hands that key to the sandbox. The hosts eligible for a secret should therefore be exact names, with no wildcards, no shared-hosting domains and no header-echoing hosts. The broad option inserts the secret for every host reachable under the environment's rules, and its value is `unrestricted`. The recommended choice for an environment variable credential's `networking` setting is `limited`, naming only the hosts the key was issued for.